Mei runs the same Agent SDK service in two places: one deployment calls the Anthropic API directly, and the other goes through a company gateway set with `ANTHROPIC_BASE_URL`. A tester enters the display name `Sonnet 5` in both. Only the first returns Claude Code's "is not a recognized model id" error.

The difference is expected. For a switch made through the Agent SDK or an app on the Anthropic API, Claude Code gives this error only to strings that can't be model IDs, such as a display name or an empty string. On any other provider, or behind a gateway or custom `ANTHROPIC_BASE_URL`, the check is narrower and only an empty string triggers it.

Mei can't count on this error to catch display names behind her gateway. Claude Code can still write its unrecognized-model diagnostic line at request time, and it can do so on every provider.